Kofi maintains the wall display at a design agency that charts Claude spending by day. He needs to know where each bar's dates come from and why a quiet Sunday still appears in the feed.

The display reads `GET /v1/organizations/analytics/cost_report`, a legacy report for Claude Enterprise organizations that needs a `read:analytics` key. Every entry of the response's `data` array is a time bucket, one interval of the chosen `bucket_width`. A bucket has `starting_at` (inclusive), `ending_at` (exclusive) and a `results` array of cost rows. Intervals with no data are included with an empty list:

```json
{
  "starting_at": "2026-09-06T00:00:00Z",
  "ending_at": "2026-09-07T00:00:00Z",
  "results": []
}
```

Otherwise `results` holds one combined row without `group_by[]`, or one row per group, up to the bucket's top 100 groups. Kofi labels each bar from `starting_at`. New integrations should use `GET /v1/organizations/analytics/cost`.